**Resolving `external_storage_in_workspace_policy`**

`external_storage_in_workspace_policy` means your organization's policy lists the bucket whose External Storage you tried to delete. The Claude Admin API puts this value in `error.details.error_code`. An External Storage is Anthropic's record of a bucket used for customer-owned storage in Enterprise Frontier Safeguards (beta). The fix has two steps: take the bucket out of the policy in the Claude Console, and then repeat the delete request.